Compaction on demand, requested with the `compaction` parameter, doesn't combine with async tool results in the Claude Messages API. If `messages` include a running result or a late result, a request that sets the parameter gets the 400 error `` `compaction` cannot be used with a running or late `tool_result` ``, even when every call has already ended. Omit the parameter. Compaction at a token threshold, a `context_management` edit that works with async tools, is the alternative, provided that `messages` have no `compaction` block that compaction on demand returned.